**Q: I'm a junior associate and my instinct is to cover everything. A colleague says the litigation-legal deposition-prep skill actually pushes for shorter outlines. Is she right?**

She is. The deposition-prep skill in Anthropic's litigation-legal plugin treats a deposition outline as oral advocacy rather than written advocacy, because it is read aloud in real time. It advises picking the 3-4 topics that actually matter instead of trying to cover everything. Its example is a 200-question outline on a 4-hour deposition, which makes the lawyer skim, and skimming is how lines of questioning get lost mid-sequence. When an outline runs long because the record is deep, the skill tells Claude to say so and flag where the lawyer should collapse it.